**Placeholders and `--load-args-file` in MCP Inspector load testing**

Placeholders such as `{{seq}}` and the `--load-args-file` option are the MCP Inspector's two ways to vary the arguments of each call in a load test, and they can be used together. They exist because a server that caches results or dedupes identical requests looks far faster under one fixed argument than it does under real traffic.

```bash
mcp-inspector --cli <server> --method tools/call --tool-name lookup \
  --tool-arg id=user-{{seq}} --load --load-args-file args.ndjson --load-requests 1000
```